**Troubleshooting: the model allowlist in Claude Code cloud sessions**

These entries assume that an administrator has set `availableModels`, the Claude Code setting that lists the models users may select.

**A cloud session won't start on the model I chose.** Check whether your organization's server-managed settings, the ones set in the claude.ai admin console, hold a non-empty `availableModels` list. If they do, the server turns down any request from claude.ai/code or the Desktop app to start a cloud session on a model that the list leaves out. Start on a listed model.

**Changing models partway through a cloud session fails.** A mid-session switch is rejected when the allowlist excludes the model you asked for.

**A model is greyed out or missing in the picker.** Claude Code's pickers on claude.ai and in the Desktop app present excluded models this way. Administrators should not read the picker as proof that the policy is in force, because it only helps users choose and enforces nothing.

**A Claude Tag session ignores the list in the admin console.** This is expected. Claude Tag sessions do run in cloud environments, but server-managed settings are not delivered to them. When such a session runs in a self-hosted environment, it still reads the managed settings file in the runner image. To set the model for Claude Tag sessions, consult "Choose the model for a scope" in the Claude Tag admin guide.

**A session in our self-hosted environment has restrictions that we didn't set in the console.** Look in the runner image. Cloud sessions that your organization routes to a self-hosted environment run on your own compute and also read the managed settings file found there. Claude Code's rules for combining managed sources determine when that file applies.